**How to fill in the cover page of an S&P Global earnings preview**

These steps apply to page 1 of report-template.md, the HTML template in the earnings-preview-beta skill of the S&P Global plugin in anthropics/financial-services.

1. Keep the disclaimer at the very top. The banner reads "Analysis is AI-generated — please confirm all outputs", and the same banner opens the appendix.

2. Write the executive thesis as 2-3 short paragraphs plus bullet points.

3. Give each of six topics a bullet: the EPS (earnings per share) estimate against consensus, the revenue estimate against consensus, what to expect on guidance, the most important sub-headline metric, the stock catalyst that would move the shares up or down post-print, and the key debate between bulls and bears.

4. Link the numbers. Each figure is wrapped in an anchor of class `data-ref` that points to a numbered appendix entry:

```html
<li><strong>EPS:</strong> We estimate <a href="#ref-1" class="data-ref">$X.XX</a> vs consensus <a href="#ref-2" class="data-ref">$X.XX</a>, [rationale]</li>
```

The appendix tells readers that every claim in the report is hyperlinked to its entry. Its table has the columns Ref, Fact, Value and Source & Derivation, and groups rows under headings such as Quarterly Financials and Valuation.

5. Weave 3-4 management quotes into the thesis as blockquotes, each placed where it supports a point and attributed to its speaker and earnings call:

```html
<blockquote>"[Key management quote supporting a thesis point]" — [Speaker], [Q# FY####] Earnings Call</blockquote>
```

The template explicitly rules out a separate "Key Management Quotes" section.